**Three ways to block an elicitation response**

A Claude Code hook has three routes for stopping a user's answer to an elicitation, an MCP server's request for input. On the `ElicitationResult` event it can return `"action": "decline"` inside `hookSpecificOutput`, print `"decision": "block"` at the top level of its JSON, or end with this line:

```bash
exit 2
```

The top-level route depends on the version: `decision` had no effect for `ElicitationResult` or `Elicitation` hooks starting in v2.1.105, and v2.1.284 fixed it.